`sandbox.enabled`, `permissions.disableBypassPermissionsMode` and `disableAutoMode` are settings that Claude Enterprise admins use to constrain how Claude Code runs. `sandbox.enabled` forces sandbox mode. The other two take the value `disable`:

```
permissions.disableBypassPermissionsMode: disable
disableAutoMode: disable
```

The first line disables the `--dangerously-skip-permissions` flag, and the second disables auto mode. Claude Console/API has no native UI for these three controls, so Console organizations push them to machines via MDM or config management.